There are 278 endpoint operations in the Zoom Contact Center API, spread over 157 path templates and grouped under 25 tags such as Queues, Users and Campaigns. Operations outnumber path templates because one path can accept several HTTP methods, such as GET, PATCH and DELETE. These figures are reported by the partner-built Zoom plugin for Claude, in the endpoint inventory named `contact-center.md` within its rest-api skill.